Tracking delivery of anything sent to a Claude Managed Agents session takes two pieces. One is application-specific: pairing the message already drawn on screen with the ID the server assigns, usually through what `events.send()` returns or by first-in, first-out order. The other is a branch inside the stream loop, shown here in TypeScript with handlers that the app supplies:

```ts
for await (const event of stream) {
  if (event.type === 'user.message') {
    if (event.processed_at == null) onQueued(event.id)
    else onProcessed(event.id, event.processed_at)
  }
}
```

That branch rests on `processed_at`: no value means the message is still queued, and a timestamp means the agent has processed it.